An old helper function at a laundry-pickup startup fetches Google tokens addressed to the company's own internal backend. A developer wants to reuse it so that a Cloud Functions dispatcher can call the Claude API, and she has to decide whom the new token should be addressed to.

In Workload Identity Federation (WIF), that addressee is the `audience`. The workload should request its Google identity token with the audience value registered on the Anthropic side, such as `https://api.anthropic.com`. In a metadata server request it goes in the query string as `audience=https://api.anthropic.com`, and the gcloud CLI takes it like this:

```bash
gcloud auth print-identity-token \
  --audiences="https://api.anthropic.com" \
  --include-email
```

After decoding, the requested value appears as the `aud` claim: `"aud": "https://api.anthropic.com"`. She changes the helper's audience to the value set as `audience` in the `match` block of her Anthropic federation rule.